When is an Amazon S3 bucket ready to be used in a workspace for Sealed Safety Data? In the Claude Console flow for Enterprise Frontier Safeguards (EFS, beta) customer-owned storage, it is ready once you have connected it and the setup test has passed, which is the last of the four setup steps. Both that test and the setup file you need come from a single place, the dialog named **Connect storage**.